When a business owner has no comparable customer result to point to, an outreach email can still describe what the owner does, without any fabricated proof. Where a result figure is used, it has to come from real customer data, and a claim that lacks such backing is dropped from the message. These are the instructions Claude follows under the outreach-composer skill, part of Anthropic's small-business plugin, which sets them out among its gotchas to keep invented evidence out of emails sent in the owner's name.